**`Could not load credentials from any providers` in the Claude apps gateway log**

This log message accompanies a 502 on every Amazon Bedrock request through Claude apps gateway on AWS. It appears when the ECS task uses the EC2 launch type with no task role, or when the pod runs on an EKS node without IRSA, the mechanism that ties an IAM role to a Kubernetes service account. The gateway then depends on EC2 instance metadata for credentials, and IMDSv2's default hop limit of 1 stops that inside a container. The preferred fix is a task role or IRSA. Fargate task roles and IRSA don't use instance metadata, so they avoid the failure.